An engineering manager, Grace, is deciding whether to let two developers spend part of a sprint on training. Past courses sent her people back with pages of notes that nobody opened again, so she asks what they would actually bring home this time.

For the Virtual Claude Code Workshop, a 1.5 hour session on Claude Code that Anthropic presents with Tenex, the stated answer is "tooling, not a pile of notes." Each attendee walks out with two items: a `CLAUDE.md` file and a skill that the attendee wrote personally. Both are checked into git, the version control system. The workshop describes them as ready to drop into the attendee's own repository on Monday morning. Grace's developers would therefore return with files they can add to the team's repo, including a skill each of them authored during the session.